**Q: What kind of company is Rakuten, and what does it use Claude Code for?**

Rakuten is a Japanese technology company with over 70 businesses, which span e-commerce, travel, fintech, digital content and communications. It has thousands of developers, and they serve millions of customers. According to Anthropic's customer case study on Rakuten, the company's engineering teams use Claude Code to automate coding tasks and shorten time to market, meaning the time it takes to get a new feature to customers. The case study says Rakuten's scale brought its own challenge: the company needed AI to speed up delivery while maintaining enterprise-grade quality and security standards.